**What survives when a session's process restarts**

Arjun, a full-stack developer, has a Claude Code background session, the kind listed in agent view (research preview). In it, Claude started a dev server as a background shell command, launched a background subagent, set up a monitor and ran a dynamic workflow. He wants to restart the session with `claude respawn <id>` and wonders what he will lose.

When a background session's process stops or restarts, each kind of work has its own outcome:

- Background shell commands and background subagents that Claude started carry over to the next process.
- Running monitors stop with the process.
- Shell commands that a subagent started also stop with the process.
- A dynamic workflow continues only when Claude relaunches it.

Arjun's dev server and subagent therefore carry on, his monitor ends, and the workflow waits for a relaunch.